**Review of a team runbook for `org:admin` sign-in with the `ant` CLI**

The draft below is meant for admins of a Claude Console organization who need a token with the `org:admin` scope, which manages the organization.

```bash
brew install anthropics/tap/ant
ant auth login --profile admin --admin
export ANTHROPIC_AUTH_TOKEN=$(ant auth print-credentials \
  --profile admin --access-token)
# ...admin work...
ant auth logout --all
```

**Install line.** The Homebrew method is for macOS. Teammates on Linux or WSL should get `curl -fsSL https://platform.claude.com/install/ant.sh | sh`, which also works on a Mac.

**Missing steps before login.** Put `ant profile list` first, so the reader records which profile has the asterisk and can return to it. Follow it with `unset ANTHROPIC_API_KEY`. Also tell readers to use a shell set aside for administration, because these commands change environment variables.

**No fallback.** If the login reports `This organization doesn't allow signing in without an API key`, the runbook should say to rerun with `--scope "org:admin"` instead of `--admin`, and warn that this token can't call Claude.

**No renewal advice.** The exported token expires quickly and is never refreshed in the variable. On a 401, rerun the `export`; if that fails to help, repeat the same login and export again.

**Last line is too broad.** `ant auth logout --all` revokes the tokens and removes every profile and credential, which suits someone whose only profile is `admin`. Everyone else should switch back, for example with `ant profile activate default`. The admin credential then remains on disk, and `ant auth logout --profile admin` revokes and deletes it when the next session won't need it.

**Audience.** State that this runbook is for people at a terminal. An automated job whose platform has an identity provider uses Workload Identity Federation, with an admin-created federation rule granting `org:admin`.